How large has a chat history become after many turns? A TypeScript program can learn the answer in tokens ahead of the next Claude API request, while that request is still unsent. It hands the accumulated conversation to the token counting method of `@anthropic-ai/sdk`, which is `client.messages.countTokens`, and then looks at the `input_tokens` property on the returned object.

```typescript
const countResponse = await client.messages.countTokens({
  model: "claude-opus-5-6",
  messages: messages, // the conversation so far
  system: system,
});

console.log(`The next request would use ${countResponse.input_tokens} input tokens`);
```